**`cost.requests` in Get Cost By Dimension**

`cost.requests` counts the API requests that fall within a row's scope in a response from the Claude API's beta endpoint `GET /v1/organizations/analytics/cost`. The field is null whenever `group_by` includes `cost_type` or `token_type`, since the count has no per-component attribution; the ungrouped response supplies the number instead. For sandbox or code-execution events, the value counts execution spans and not HTTP requests, and such rows surface with `product: null`.